# Knowledge cutoffs in Claude models

Every Claude model has a knowledge cutoff: the date up to which its training data extends. Anthropic is constantly updating Claude's data, but that ongoing work does not remove the cutoff, and each individual model still has a date where its training data ends. A model may be unaware of events or information from after that date.

The effect shows up in questions about recent developments. When someone asks a Claude model about something that happened after the model's cutoff, the model may not have accurate information.

The cutoffs that Anthropic lists in the Claude Help Center cover almost three years. Claude Opus 3 marks the early end, with training data up until August 2023. The late end is June 2026, and five models share it:

- Claude Fable 5.2
- Claude Fable 5.1
- Claude Opus 5.5
- Claude Sonnet 5.5
- Claude Haiku 5.5

Two patterns are visible in that group. Both Claude Fable 5.2 and Claude Fable 5.1 were trained on data up until June 2026, so the higher version number does not bring a later cutoff in this pair. The three 5.5 models, across the Opus, Sonnet and Haiku names, also stop at that same month.

The gap between the two ends matters in practice. A question about an event in 2025 falls inside the training period of Claude Sonnet 5.5, while Claude Opus 3 may know nothing about it. More detailed information on the models appears on the Models overview page in Claude Docs.